Signals, ChemDraw, BioDesign and related scientific systems supply what Revvity Signals AI's Claude marketplace listing calls "trusted scientific intelligence." Pairing that intelligence with the reasoning of a foundation model is, by the listing's own account, the job of one component. That component is the Signals AI MCP Server, which sits behind the connection between Claude.AI assistants and the Revvity Signals platform.